The Zoom plugin for Claude, a partner-built plugin in the anthropics/knowledge-work-plugins repository, includes an Unreal Meeting SDK reference called "Unreal Versioning and Compatibility". One of its compatibility practices is to keep a version matrix with three dimensions, stated as "Unreal Engine version x wrapper version x Meeting SDK behavior". The wrapper here is the Unreal package of the Zoom Meeting SDK, so the matrix relates each engine and wrapper version to how the Meeting SDK behaves.